A neighborhood bookstore gets a rambling demand letter from a stranger claiming to own a common word, and the owner asks her lawyer whether she can simply not answer. Option D, ignore (and preserve), in the cease-desist skill of Anthropic's ip-legal plugin (claude-for-legal repository) addresses that choice.

According to the skill, ignoring an incoming cease-and-desist letter fits when the claim is frivolous, the sender has no apparent capacity to sue, and the deadline has no legal consequence. Staying silent still carries risks. Silence can be used as non-denial in some contexts, and a filing may follow. A legal hold is required regardless. The next steps are to issue the legal hold through the matter-level process, log the demand and move on.